The `is_public` parameter of the `save_note` tool was never named by the user in the test run of the Claude Cookbook's Pydantic tool use recipe (April 12, 2024), a Python example whose code sets the model to `claude-opus-5-5`. The request asked for a "private note" with priority 4, and Claude inferred that `is_public` should be False. Its tool call also carried the note text and the author's name and email:

```python
{'note': 'Remember to buy milk and eggs.', 'author': {'name': 'John Doe', 'email': 'johndoe@gmail.com'}, 'is_public': False, 'priority': 4}
```